"Pipeline reviews" is a sales use case on Claude Academy that runs in Claude Cowork and is listed at 10 minutes. In this workflow, Cowork takes the week's sales pipeline, gives every open opportunity a score, and flags the deals that are at risk along with the reason for each flag. It then writes a review doc for the team's weekly pipeline meeting.